The exam-forecast skill in the claude-for-legal law-student plugin opens its statement of purpose with the line "Every professor's exam has fingerprints." By this it means that the same hypo (hypothetical) structures recur, the same traps come back and the same subject ratios repeat. The skill is explicit about its limits and calls its output "A forecast, not a prediction." It cannot say what is on the exam. It can report what appeared on past exams and what is likely to recur given the coverage of the syllabus.